Ingrid, a data engineer, runs three Claude Code sessions that send each other messages. Two receive their messages right away. The third, which she started with permission checks bypassed for a long cleanup job, shows an incoming message waiting for her go-ahead, and she suspects that something is broken.

This is the behavior that Claude Code 2.1.224 introduced when it added the `crossSessionInbound` and `dialogExpiry` settings. A cross-session message is one that a Claude Code session sends to another. When the recipient is running with bypassed permissions, the message is held for the user's approval. Messages to other sessions are delivered automatically.

The cleanup session therefore gets its message once Ingrid approves it. From 2.1.232, `/config` also has rows for "Dialog expiry" and "Messages from your other sessions", the latter offering accept, hold or refuse for inbound messages.